Noor runs a print shop and wants her ordering assistant, built with the Claude Agent SDK in TypeScript, to show customers all nine paper stocks in one question, each named with a long sentence about weight and finish. Her developer started from Anthropic's HTML previews demo and wonders whether the layout can simply grow.

The limit is in the tool. `AskUserQuestion`, which Claude calls to ask a clarifying question with selectable options, allows no more than 4 options per question, and its labels are short strings. An option also has a `description` and, with `previewFormat: "html"` enabled, can have an HTML `preview`.

Nine long-labeled choices in a single question therefore don't fit. For answer types richer than this, such as a multi-field form, the developer can define a custom tool whose input schema matches what the UI collects.